**Q: Can someone paste a working curl command for editing a memory store on the Claude API directly (api.anthropic.com)?**

This calls the beta Update a Memory Store endpoint, with your store's `memstore_...` ID in `$MEMORY_STORE_ID` and your key in `$ANTHROPIC_API_KEY`:

```bash
curl https://api.anthropic.com/v1/memory_stores/$MEMORY_STORE_ID \
    -H 'Content-Type: application/json' \
    -H 'anthropic-version: 2026-10-21' \
    -H 'anthropic-beta: agent-memory-2026-07-22' \
    -H "Authorization: Bearer $ANTHROPIC_API_KEY" \
    -d '{}'
```

The endpoint's method is POST. The body here is an empty JSON object, so replace `{}` with whichever of the optional fields you want to change: `name`, `description` or `metadata`. For instance, `-d '{"description": ""}'` clears the description. An archived store makes the request fail with HTTP status 400.